**Asked to log in to Claude Code despite having signed in before**

Logging in again at the prompt resolves one common-looking puzzle in Claude Code: first-launch setup asks for a login that the user expected it to skip. Several causes are possible, and this remedy fits the one where the previous credentials have lapsed and Claude Code is unable to refresh them. That cause is an expired sign-in.